**I'm filling in a feature matrix for the Claude API and have one "data handling" column. Can I put a single yes or no for thinking titles?**

A single cell would be wrong, because the answer splits in two. Thinking titles, a beta feature that streams brief status lines about what Claude is working on, have these statuses:

| Item | Status |
| --- | --- |
| Zero data retention | Eligible, with restrictions for Covered Models |
| HIPAA | Not eligible |

Both rows describe `/v1/messages` requests that use `display: "titles"`. The HIPAA row also has an enforced consequence worth a note in your matrix: a request from a HIPAA-enabled organization that sends the `thinking-display-titles-2026-12-01` beta header returns a 400 error.